**`SessionStore` adapter versus a `/data` volume in the Claude Agent SDK**

A `SessionStore` adapter mirrors Claude Agent SDK transcripts to shared storage such as S3, Postgres or Redis. It is the persistence choice for multi-host production. A session is one conversation (prompt history, tool calls and results) that the SDK writes to disk so it can be resumed later. When the agent runs on a single host or on Modal, a volume mounted at `/data`, as in the Claude Cookbook's Python hosting example, is fine for keeping those sessions.